For two years' worth of seed-catalog updates, a nursery's agent loop has read `input.action` from each tool call. It runs on Claude Opus 4.5, which is deprecated on Anthropic-operated platforms, and the developer wants a different model without touching the loop this season.

The loop is written for `computer_20251124`, a beta version of Claude's computer use tool for desktop control, sent with the `computer-use-2025-11-24` header. These models can use that version:

- Claude Opus 5, Opus 4.8, Opus 4.7, Opus 4.6 and Opus 4.5
- Claude Sonnet 5 and Sonnet 4.6
- Claude Fable 5.1 and Fable 5
- Claude Mythos 5.1 and Mythos 5

Choosing Claude Opus 4.8 or Claude Sonnet 5, for example, lets the tool entry and header stay as they are. Claude Opus 5.5 on the Claude API would not work that way, because it returns a 400 error for earlier versions.